# Review exercise: true or false about Claude Desktop's August 2026 releases

Judge each statement, then read the answer. "3P" refers to third-party deployments of Claude Desktop.

**1. Setting `modelPrefer1mContext` to `true` switched all users to a 1M-context model.**
False. The 3P setting from v1.28929.0 (2026-08-11) never changed a saved selection. It affected only users who had not chosen a model, starting them on the default model's 1M-context variant when the deployment marked or reported that model as 1M-capable, auto-discovered models included. Its default was `false`.

**2. History import accepted only a Claude.ai data export.**
False. With `claudeAiImport.enabled` set to `true`, 3P users on v1.28929.0 could open Settings > Import and also bring in terminal Claude Code sessions. Cowork, Code, and Chat sessions were eligible too, whether from other Claude installs on the same computer or from an app data folder the user chose.

**3. A permission mode picked in one Code folder became the default for the whole machine.**
False from v1.26832.0 (2026-08-06). That release limited a permission-mode pick to the folder where it was made.

**4. The macOS app gained the standard full-screen keyboard shortcut in v1.28929.0.**
True. The release added the shortcut together with an Enter Full Screen and Exit Full Screen item in the View menu.

**5. All four changes above came in the same release.**
False. The folder-level permission mode dated from v1.26832.0 on 2026-08-06. The 1M-context preference, history import, and the full-screen shortcut followed in v1.28929.0 on 2026-08-11.